**We spin up a Claude workspace for every new client project from a script. I promised my manager the same script would hand back a ready-to-use API key. Did I overpromise?**

Yes, on the key part. The Admin API can create the workspace through `/v1/organizations/workspaces`, but it has no way to create an API key, because key creation happens in the Claude Console.

Plan the flow with one manual step: the script creates the workspace, then someone creates the key in the Console. From that point automation can resume, since the Admin API can read existing keys, rename them, and change their status. Provisioning the new key is the piece that can't be scripted with this API.